**Staying on a 4.x model with Azure hosting**

Some teams want to remain on the 4.x generation while using Microsoft Foundry (hosted on Azure). If they also want adaptive thinking, with Claude deciding on every Messages API request whether to think and for how long, three of the four 4.x models that support the feature drop out: Claude Sonnet 4.6, Claude Opus 4.6, and Claude Opus 4.7 have no entry on that platform's list. The one that remains is Claude Opus 4.8.